**How did Claude's memory work for Team and Enterprise when Anthropic announced it in August 2026, and has that changed since?**

Under the August 25, 2026 announcement, admins on Team and Enterprise plans controlled whether memory was available to their organization, and each individual user had memory off until turning it on. Anthropic later added an update that changed the default, though only for part of its customer base: members of most Team and Enterprise organizations created on or after October 31, 2026 (Pacific Time) now have memory on by default. For organizations created before that date, nothing changed, so the original opt-in arrangement still describes them.